A freelance web developer juggles four client projects. On Monday mornings he cannot remember which ones are waiting on him, and notes from Friday's session are often missing because nobody wrote them down.

The Baton plugin for Claude Code handles both problems through its local hooks, and it adds a third behaviour. First, a session opens on a board that shows what is whose move, so he sees at once where things stand. Second, a turn that leaves the session's work unrecorded is handed back, which keeps the task logbook from falling behind. Third, when a message names a task, Baton brings up that task's record. If he mentions one client's redesign task by name, its record appears without his hunting for it. The hooks load in Claude Code, not in a claude.ai chat.